A game developer's Claude Code mod draws a level picker that works in the terminal. In the Desktop app the picker never shows up, and he has started keeping a second copy of the mod with a simpler layout for colleagues who work there.

One mod can serve both groups. The terminal, the Desktop app and the VS Code extension don't all draw the same elements, so he first checks the elements table to confirm which of his elements the Desktop app lacks. Then, inside the hook that returns the drawing, he reads `e.surface` and branches on it. Where the app lacks the element, the hook returns a different tree built from elements that app can draw, and in the terminal it keeps returning the original picker. With that branch in place he can delete the second copy.